**Why Supermetrics Built a Claude Connector**

Supermetrics is a software startup based in Europe that builds marketing data infrastructure for more than 200,000 businesses. Its customers had plenty of dashboards, but dashboards had a limit that founder and co-CEO Mikael Thuneberg described this way: "Dashboards are fixed: they answer the questions their designer anticipated, and nothing else." A marketer with an unanticipated question had two choices: wait for a technical colleague, or export the data and reconcile it by hand.

AI assistants could have closed that gap, but a wrong number in a client report is expensive, because someone spends real budget on it. Anthropic's case study of Supermetrics says this risk kept many agency teams from trusting AI with client-facing work. Supermetrics responded by ranking accuracy and consistency first in every round of model testing.

The company released its MCP server, the service whose tools an AI assistant calls to fetch Supermetrics data, across the major AI assistants. Its heaviest investment went to Claude, where the experience matched how marketers work. The case study gives two reasons. Claude Cowork renders charts inline in the conversation, so a marketer can read a report instead of parsing raw numbers. Claude's connector marketplace was also far enough along for the team to build on with confidence.

The resulting Claude connector handles the kind of question a dashboard leaves open. A marketer can ask Claude why a campaign underperformed and receive an answer pulled live from their ad and analytics platforms. If the marketer approves, Claude can pause or adjust that campaign without leaving the conversation.